**I'm new to this. I was told I need an "org:admin token" to remove a workspace from a federation rule. Where do I get one?**

What you need is an OAuth access token with the `org:admin` scope, which the Claude API's Remove Federation Rule Workspace endpoint requires. That endpoint disables a workload identity federation rule for one workspace. Two routes lead to the token. The first is the login command with the scope requested:

```bash
ant auth login --scope org:admin
```

The second is a workload identity federation rule, which can also supply an `org:admin`-scoped token. Either token works for `DELETE /v1/organizations/federation_rules/{federation_rule_id}/workspaces/{workspace_id}`. An Admin API key is not a substitute, since this endpoint does not accept one.